**Totalling cache creation tokens from the Admin API**

Counting all cache creation tokens in Anthropic's messages usage report takes an addition, because the Admin API's `usage_report/messages` endpoint splits them in two. One part is reported as `ephemeral_5m_input_tokens` and the other as `ephemeral_1h_input_tokens`, so reading only one field can undercount. Both live one level down from the result, inside an object named `cache_creation`. A Python expression for the total, given a single `result`:

```python
cache_creation_tokens = (
    result.get("cache_creation", {}).get("ephemeral_1h_input_tokens", 0)
    + result.get("cache_creation", {}).get("ephemeral_5m_input_tokens", 0)
)
```